Hamid, an operations lead at a solar installer, wants the claude.ai chats that sit inside the "Spring bids" project. His first attempt names only the project and expects chats from everyone in the company.

On `GET /v1/compliance/apps/chats`, the List chats endpoint among the Claude API's compliance endpoints, `project_ids[]` filters by project, but it requires `user_ids[]`. It is not supported for org-wide queries, meaning those that omit the user filter. Hamid looks up the project ID, then sends it with the IDs of the people whose chats he wants, up to 10 per request:

```http
GET /v1/compliance/apps/projects
GET /v1/compliance/apps/chats?user_ids[]=<user_id>&project_ids[]=<project_id>
```

One kind of project contributes nothing: a project whose `is_coordinated` is true holds no chats, so passing its ID adds none to the results.